**How do I put HTTPS on the SPIRE OIDC Discovery Provider so Anthropic can read it?**

*Do I need a separate proxy for TLS?*

A proxy is optional. The provider serves the OIDC discovery document and the JSON Web Key Set (JWKS) over HTTPS, and you can terminate TLS either with its built-in ACME support or at a load balancer placed in front of it. For Claude API Workload Identity Federation (WIF) in `discovery` mode, the endpoint must be publicly reachable. An ACME-based `oidc-discovery-provider.conf` looks like this:

```text
domains = ["oidc-discovery.prod.example.com"]

server_api {
    address = "unix:///run/spire/sockets/private/api.sock"
}

acme {
    email        = "platform@example.com"
    tos_accepted = true
}
```

The hostname under `domains` must be the one in SPIRE Server's `jwt_issuer`, and this config needs access to SPIRE Server's API socket.